The head of developer tooling at a software firm has budget to help colleagues write code with AI assistance. He is unsure whether to simply hand out access or to invest in supporting material around the tool. MagicSchool, the K-12 AI platform, invests in the supporting material. Chris Rohlfs, its Staff Data Scientist for AI Trust, Safety, and Quality, told Anthropic that Claude Code is an integral part of the company's AI Assisted Coding initiative. According to Rohlfs, MagicSchool is focusing on infrastructure meant to enable and amplify Claude Code within its development process. He named four kinds of things the company is creating for this purpose: agents, rule sets, skills and plugins. MagicSchool's engineering team has been adopting Claude Code beyond the company's safety work, which includes a Claude-powered layer that moderates student messages.